A data engineer named Farid runs Claude Code in auto mode, and it keeps blocking the same chained command. He is tired of approving it one time after another. His scripted runs have a separate problem: they stall on a program that his permission rules allow.

Two improvements in Claude Code 2.1.348 match these cases. The prompt shown after auto mode blocks a command now lets commands with pipes or `&&` be allowed for the session, not just once. Farid can approve his chained command for the rest of the session.

The second concerns `claude -p` and `dontAsk` mode. When a permission rule allows a program but not through `xargs`, Claude now runs the program directly instead of giving up.